API keys and tokens must stay out of the `provider "anthropic"` block. Whatever is written in that block of the Anthropic Terraform provider is also carried into plan files, so a secret placed there is exposed in those files too. The recommended Claude API credentials need no secret in the block: Workload Identity Federation for pipelines, an `ant auth login` profile at a terminal, and the `profile` argument when a configuration should always use one profile.